**Adding a "browse the web" switch to our chat UI**

*Users could flip it mid-chat. On means Claude gets web search and web fetch, off means neither. We use prompt caching heavily. Anything to fear?*

Each flip will cost you cached content. On the Claude API, the two web tools share the same pitfall: enabling or disabling either web search or web fetch invalidates both the system cache and the messages cache. A second risk applies on models with preserved thinking. Editing the tools, for example by adding web search, invalidates the thinking blocks after the edit, and a request that sends those blocks back can get a 400 error. To avoid that error, change tools or instructions by appending a message.